**The four steps of the "Image to CAD" workflow**

The "Image to CAD" workflow, an example app built with Claude that turns an image of a metal part into a STEP file (an industry standard for 3D models), runs in four steps:

1. Feed the image into Claude and ask it to describe the object in detail.
2. Ask Claude to model the object with the CadQuery library, based on the description.
3. Create a rendering of the 3D model.
4. Ask Claude to grade the rendering against the original image. If there are issues, fix them and repeat.